`ask-caisey.md`, in the Claude for Financial Advisors plugin, sets the tone of questions sent to CAISey, CAIS's assistant. Claude is told to ask plainly and politely, as an advisor would. A question never mentions the plugin, a skill, a schema, Claude, or how the answer will be read. A separate rule in the same file says never to ask for terms, disclaimers or disclosures.